No error message warns a developer when coordinate conversion goes wrong after a switch to Claude Haiku 5.5. An application that maps points or bounding boxes from one image size to another can simply compute incorrect positions if it keeps limits meant for a different model. The fix lies in the conversion logic, which needs Claude Haiku 5.5's own long-edge limit (2,576 pixels) and visual-token limit (4,784).